Clinicians can start reading chart summaries while the text is still being generated, which fits the workflow more naturally to a live primary care visit. Two things combine to make this possible: streaming responses in the UI, and a 61% drop in the median time to start seeing insights. That drop came when Elation Health migrated its Clinical Insights feature to Claude, with Claude Haiku 4.5 now the model behind it.